**Q: Does Cox Automotive use Claude internally, or only in customer-facing products?**

It does both. Alongside its three customer-facing uses, Cox Automotive uses Claude to improve its own internal data governance processes. The system takes sparse metadata as a starting point and generates comprehensive descriptions of the datasets in the company's enterprise data platform. With those descriptions, teams across Cox Automotive can better understand and use data assets. Anthropic's case study says this reduces friction and creates a "flywheel effect" for powering further AI applications.